**The `/webhook` route in the Zoom plugin's replay example**

The `/webhook` POST route in the Node.js replay example of the Zoom plugin's testing guide records every request body before handling it. It builds a file name from the current timestamp and the Zoom event name, writes the body as indented JSON with `fs.writeFileSync`, and then processes the event normally. The Zoom plugin is a partner-built Claude plugin in Anthropic's knowledge-work-plugins repository.

```javascript
const fs = require('fs');

// Save incoming webhooks to file
app.post('/webhook', (req, res) => {
  const filename = `webhooks/${Date.now()}_${req.body.event}.json`;
  fs.writeFileSync(filename, JSON.stringify(req.body, null, 2));
  
  // Process normally...
});
```